Two builds of a used-car pricing assistant hit the same five-lookup ceiling, yet their logs look different. One shows a named error code, and the other shows a program run that failed.

Both builds use Claude's web search tool in the Messages API with `max_uses` set to 5. The symptom depends on how the search was called.

When Claude calls web search directly and exceeds the limit, the `web_search_tool_result` block is an error whose code is `max_uses_exceeded`.

The second build uses `web_search_20260209`, which by default searches from code execution. This is dynamic filtering: Claude runs code that filters results before they enter the context window. Exceeding the limit there ends the code execution run with an error.

The assistant's monitoring should watch for both outcomes. Failed searches count toward the limit too, so it can be reached with fewer than five successful lookups.